Most people using the older Slack app in a workspace with no Claude Tag connection now see a notice where they once got an answer, and Pro and Max accounts are no exception. The Claude Code 2.1.334 changelog gives the cause under Claude Tag: the earlier Claude in Slack app's remaining answers in such workspaces were removed.